Getting `404` from Anthropic's Compliance API while holding a working Activity Feed key can simply mean there is nothing to read yet. For an eligible customer with Access Transparency enabled, the signed record of events is not created at enablement. The first Access Transparency event recorded afterward is what creates it, and until that happens every one of its endpoints answers `404`. That record is the transparency log, a beta part of Access Transparency, and the Activity Feed key and scope are the ones that read it.